Nadia, a platform engineer at a publishing house, has connected Claude to internal systems with one-off glue code, and each new app needs a fresh copy. She wants a modular approach. The Model Context Protocol (MCP) is the protocol for building modular AI applications, and the Claude Academy course "Claude on Google Cloud" has a section of that name. There, Nadia learns to create custom tools, resources and prompt templates, to implement MCP servers and clients, and to handle the full integration lifecycle. One requirement needs attention beforehand: the project in this section calls the Claude API directly, so she needs a Claude API key alongside her Google Cloud account.